**Must lawyers grade every test summary before launch?**

*My manager assumes that evaluating Claude's legal summaries means attorneys scoring the entire test set by hand. We don't have those hours. Is she right?*

That isn't the usual practice. Human evaluation, in which legal experts judge the quality of the summaries Claude generates, is expensive and time-consuming at scale. For that reason it is often done on just a few summaries, as a validation check before the solution is deployed to production. Legal experts can contribute in a second way too: they can create the reference summaries that metrics such as ROUGE compare against. The small sample applies to pre-launch evaluation. Once deployed, summaries should still carry a notice that they are AI-generated and should be reviewed by legal professionals.